**Handling a meeting's RTMS stream from start to stop**

A webhook handler that follows a meeting's RTMS stream waits for `meeting.rtms_started`, takes `meeting_uuid` as the payload ID, and treats `meeting.rtms_stopped` as the signal that the stream has ended. The app behind that handler is a General App. Together, those two events, that identifier and that app type make up the Zoom Meetings row in the RTMS webhooks reference of the Zoom plugin, found in anthropics/knowledge-work-plugins.